A market-research tool summarizes long industry reports, and its prompt tells Claude to copy out a supporting quote after every finding. The quotes are often longer than the findings, and the developer sees them swelling the output token count.

The citations feature of the Claude API may lower that cost. When a report is sent as a document with `citations.enabled=true`, each citation carries a `cited_text` field holding the supporting passage, and `cited_text` does not count toward output tokens. The developer can remove the instruction to write out direct quotes and show `cited_text` to readers instead. Savings are possible rather than certain: they apply when the earlier approach asked Claude to output direct quotes, and enabling citations slightly increases input tokens through system prompt additions and document chunking.